**`IZoomSDKRenderer`**

`IZoomSDKRenderer` is an interface of the Zoom Meeting SDK for Windows that sets the raw data resolution and subscribes to video. The partner-built Zoom plugin in Anthropic's knowledge-work-plugins repository lists five methods. `setRawDataResolution(ZoomSDKResolution)`, `subscribe(uint32_t userId, ZoomSDKRawDataType)` and `unSubscribe()` each return `SDKError`. `getResolution()` returns the resolution as a `ZoomSDKResolution`, and `getSubscribeId()` returns the user ID as a `uint32_t`.